Guided relaxation scripts for a meditation app keep arriving with headings, bold phrases and bulleted breathing steps. The developer looks at the prompt sent to the Claude API and notices how it is written:

```text
## Task
- Write a **five-minute** relaxation script
- Tone: *calm*
```

A prompt's formatting might influence the formatting of Claude's reply. For current Claude models, including Claude 4.6 and later models and Claude Haiku 4.5, the advice is to match the prompt's style to the output wanted. Removing Markdown (the headings, bullets and emphasis marks above) from the prompt can reduce the Markdown in the output. The developer rewrites the same request as ordinary sentences:

```text
Please write a five-minute relaxation script in a calm tone. A narrator will read
it slowly from beginning to end.
```

The effect is an influence rather than a guarantee. For more control, add explicit guidance about the formatting you want.